**Q: My MCP server returns a bare `401`, no extra headers. How does Claude find my auth server?**

It looks in the standard places. When an MCP server is used as a Claude connector, its `401` response can include a `WWW-Authenticate` header with a `resource_metadata` pointer. Without that pointer, Claude looks for two things at the standard `/.well-known/` paths on the MCP server's origin: the protected resource metadata and the authorization server metadata. If those paths return `404` and you haven't pointed Claude elsewhere, Claude can't locate your authorization server. OAuth discovery then fails, which can appear as "Couldn't reach the MCP server." So with a bare `401`, the well-known paths have to answer, or you need to add the header with its `resource_metadata` pointer.